Greenhouse climate controllers at a tomato grower report to an MCP server on the farm's network, and the platform engineer wants the connection to Claude agents to authenticate with the identity provider the farm already uses.

Programmatic access for MCP tunnels (research preview on Claude Platform) fits. It is built on Workload Identity Federation and configured while creating the tunnel in the Claude Console. The tunnel stack, which runs inside the farm's network, then mints short-lived API tokens from the identity provider.

Four things have to be in place:

- Permission to manage federation rules.
- A registered OIDC issuer for the identity provider.
- A federation rule with the `workspace:manage_tunnels` scope.
- That rule's service account added to the tunnel's workspace, since the Tunnels API authorizes against the service account's workspace memberships.